An agent that reconciles invoices for a catering business runs as a Managed Agents session on the Claude API. Its Go developer has written by hand the code that notices each request for the company's own `fetch_invoice` function and executes it, and would like to delete that code.

The Go SDK has a session tool runner for this purpose, as do the Python and TypeScript SDKs. It runs the developer's tools in response to a session's custom tool calls, so `fetch_invoice` executes when the session asks for it.

One distinction matters for the design: the session tool runner does not drive the agent loop. The Managed Agents session itself runs that loop. With the Messages API, by contrast, the tool runner handles the agentic loop. Tool runner support for Managed Agents is in beta, covers all models, and is listed for the Claude API and Claude Platform on AWS.